"The AI Investment Firm", published by Anthropic, assigns a parsing job on the trading desk to smaller Claude models. Their inputs are dealer runs, axes, chat and broker emails. From these the models produce structured quotes and market color, and that output feeds two destinations: research and the desk's quote history.